Who the agent is and what it should do right now are separate questions in the Claude Managed Agents beta. The job at hand, such as adding a function to a file, should be described in a user message. The persona and the way the agent behaves are part of the agent's stored configuration, written as a system prompt. That prompt goes in the `system` field, which C# and Go spell `System` and Ruby spells `system_`.